A travel booking app starts its agent as soon as a chat window opens and learns who the traveler is a few messages later. The developer planned to hand the agent that traveler's saved notes at that point. With Claude Managed Agents, the notes belong in a memory store (public beta), a set of text documents that persists across sessions, but the timing has to change. Memory stores attach at session create time only, because `sessions.resources.add()` does not accept the `memory_store` type.

The app therefore needs the traveler's store ID before it creates the session. In the Python SDK:

```python
session = client.beta.sessions.create(
    agent=agent.id,
    environment_id=environment.id,
    resources=[{"type": "memory_store", "memory_store_id": store.id}],
)
```